A wedding planner uses an in-chat panel that lays out seating charts. The space sits empty for a while before anything appears, and the developer would like a placeholder there, plus a way to remove it if the request is stopped.

MCP app widgets built on `@modelcontextprotocol/ext-apps` have two handlers for this, described in the messaging reference of Anthropic's `build-mcp-app` skill. The first, `app.ontoolinputpartial = ({ arguments }) => {...}`, fires while Claude is still streaming the tool's arguments. The reference suggests using it to show a skeleton, a placeholder such as "Preparing: <title>…", before the result lands.

The second, `app.ontoolcancelled = () => {...}`, fires if the call is aborted. That is where the developer clears the skeleton, so the planner isn't left looking at a placeholder for a chart that will not arrive.